**Q: I assume I have to put `mcp-tunnels-2026-06-22` in `betas` myself before the tunnel certificates data source in the Anthropic Terraform provider will work. Correct?**

No, you can skip that step. The `anthropic_beta_tunnel_certificates` data source always sends `mcp-tunnels-2026-06-22` in the `anthropic-beta` header, whether or not you set `betas`.

The data source's `betas` argument is an optional list of strings for further values. Whatever you put there is sent in addition to `mcp-tunnels-2026-06-22` and in addition to the `betas` configured on the provider itself. The header therefore draws on three places: the value that is always sent, the provider's own `betas`, and the `betas` on this data source. If you need no extra values, leave the argument out.